**Q: I just registered for Anthropic's Claude Code, Level 2 workshop. What should be ready on my laptop before I join?**

Have Claude Code installed and signed in with any paid Claude plan, using your company's plan if you have one. Your laptop also needs git and Node. Beyond the laptop, you need a GitHub account that can add a GitHub Action to a repo. Anthropic asks you to do this setup before you join and to run your first prompt before the session starts, so that you are ready to build from the first minute.